**Which permission modes count as bypassing for session messages?**

Auto, `acceptEdits` and `dontAsk` are all treated as prompting modes, while plan mode lands in the bypassing class when the session is an interactive terminal session with bypass permissions available. Claude Code sorts sessions this way, bypassing versus everything else, so it can compare the sending and receiving sessions for each cross-session message. Some cases fall outside the comparison, such as messages refused in certain Agent SDK apps. The sorting drives Claude Code's default handling, used when no value of `crossSessionInbound` applies.